To decide which model runs, what system prompt it follows and which tools it may call in Claude Managed Agents, put those values on the agent object, as `model`, `system` and `tools`. To get a provisioned sandbox that uses that configuration, create a second object that points back at the agent. That second object is the session. With the Python SDK's beta namespace, the first step is `client.beta.agents.create(...)` and the second is `client.beta.sessions.create(...)`, whose `agent` argument carries the reference.